PHP's `array` type maps to the JSON Schema type `"array"` when the Claude PHP SDK derives a schema for structured outputs, where Claude's response is JSON that follows the schema. Scalar element types aren't carried over. For `string[]` or `int[]`, the SDK leaves out `items`, the keyword that describes an array's elements, and produces only `{"type":"array"}`.

```php
use Anthropic\Lib\Concerns\StructuredOutputModelTrait;
use Anthropic\Lib\Contracts\StructuredOutputModel;

class Quiz implements StructuredOutputModel
{
    use StructuredOutputModelTrait;

    /** @var int[] */
    public array $scores; // {"type":"array"}
}
```